# Design note: deletion and risk in Claude Cowork

Three controls in Claude Cowork deserve attention before they are clicked, because each reaches further or behaves differently than its label might suggest. The descriptions hold for accounts where **Chat** and **Cowork** are separate options in the message box.

**Allowing file deletion.** While working in a folder on your computer, which needs Claude Desktop, Claude can request permission to permanently delete files. The request may name one file, yet **Allow** applies to the whole folder and lasts for the remainder of the session. Other files in that folder fall under the same permission. A file deleted this way cannot be restored.

**Skipping approvals.** The approval mode determines when Claude asks before acting. In **Skip all approvals**, labeled **Skip** on the picker, Claude never pauses, and unsafe actions are no exception. Connector tools that you have set to **Needs approval** also run with no prompt. This mode can put your data at risk. On Team and Enterprise plans it appears only after an admin allows it.

**Deleting a task.** You can delete a Cowork task whenever you like. Either click "⋮" beside the task and use the "Delete" option, or select tasks in your Tasks list and click the trash icon. Removal happens in two stages: the task disappears from task history at once, and it is deleted from Anthropic's backend storage systems within 30 days.